**Claude Security GitHub Action, PR from a fork: what happens?**

By default, the job fails. The Claude Security plugin for Claude Code reviews pull requests through its GitHub Action, a beta capability that Anthropic announced on Nov 24, 2026, and the Action's job fails by default on pull requests that come from forks. If a contributor opens a pull request from their fork and the job fails, that is the default behavior Anthropic describes.

Some other pull requests are handled differently. With the sample workflow, Dependabot pull requests pass with no scan instead of failing.